Sofia is building a Claude Code plugin in which users write their own instructions in a settings file, and her script should hand that text back to Claude. The parsing reference in the plugin-settings skill of Anthropic's plugin-dev toolkit shows how: extract the markdown body of the `.claude/plugin-name.local.md` file (the text after the second `---` line) and emit JSON with `"decision": "block"` and the body as `"reason"`.

The reference first shows the JSON assembled by concatenating strings inside `echo`, then marks as important that `jq -n --arg` is the safer way to construct JSON with user content. Since Sofia's users write the text, she follows that form:

```bash
PROMPT=$(awk '/^---$/{i++; next} i>=2' "$FILE")

jq -n --arg prompt "$PROMPT" '{
  "decision": "block",
  "reason": $prompt
}'
```

Here `$FILE` is the settings file's path, and `--arg prompt` passes the body to jq as `$prompt`.